An apprentice working on a train delay announcer asks her mentor why values inside the Claude client's Java objects are wrapped in a container, when a bare `String` or `Long` looks simpler. She is half ready to write a utility that flattens everything.

The wrapper is `JsonField<T>`, and the Anthropic Java SDK uses it for fields in place of plain `T` because it enables three things. It represents the difference between a value that is absent and a value that is explicitly null. It allows an API response to be validated against its expected shape lazily. It also makes undocumented API functionality usable from the typed classes.

Flattening each field to a bare Java reference would leave a single `null` standing for both "absent" and "explicitly null", so the mentor advises keeping the SDK's objects intact wherever that distinction matters to the announcer.